# How to send a compaction request that keeps recent turns (Python SDK, Claude API)

Compaction has the API summarize older messages into a compaction block. On a model with preserved thinking, which checks sent-back thinking against its conversation, the thinking in turns you keep after that block can stay valid. The feature is in beta on select models and is used through the Messages API.

**1. Pick a supported model.** On the Claude API you can choose Claude Fable 5.2, Claude Fable 5.1, Claude Mythos 5.2, Claude Mythos 5.1, Claude Opus 5.6, Claude Opus 5.5, Claude Sonnet 5.6, Claude Sonnet 5.5 or Claude Haiku 5.5. If the code must later move between platforms, choose Claude Opus 5.5, Claude Sonnet 5.5 or Claude Haiku 5.5, which are supported on all of them.

**2. Send the required beta header.** Its value is `compact-2026-09-04`. Beta headers open up experimental features and new model capabilities ahead of their arrival in the standard API. In Python, pass it in `betas` on `client.beta.messages.create`.

**3. Summarize the older messages and leave the recent ones out.** Here `history` holds two complete turns, and `SYSTEM` is the same system prompt those turns used.

```python
import anthropic

client = anthropic.Anthropic()

summary = client.beta.messages.create(
    model="claude-opus-5-5",
    max_tokens=16000,
    system=SYSTEM,
    betas=["compact-2026-09-04"],
    thinking={"type": "adaptive"},
    messages=history[:2],
    compaction={"type": "summarize"},
)
if summary.stop_reason != "compaction":
    raise SystemExit(f"No summary: {summary.stop_reason}")

history = [
    {"role": "assistant", "content": summary.content},
    *history[2:],
    {"role": "user", "content": "Which day should the release go out?"},
]
```

**4. Continue the conversation.** Send the new `history` with the same beta header and an unchanged `system` and `tools`, and leave the kept messages exactly as they were.